**Glossary: terms used when running evals in `/claude-api hillclimb`**

These definitions cover the loop that improves a Claude-powered app by changing it and re-running a fixed eval.

**Runner.** The eval command. The main session launches it directly through `Bash`, never by way of an `Agent` subagent.

**Analyzer.** The single subagent that the loop uses. It can be spawned while the runner is busy in the background.

**Idempotent resume.** The runner resumes per (case, rep) pair, a rep being one repetition of a case. If `vN/results.jsonl`, the round's results file, holds too few rows, issuing the identical command again continues from the stopping point.

**Allowlist entry.** The user's session-long permission for the runner command. This entry is the loop's security boundary: anything the command executes does so under the user's standing approval. For that reason the runner's dependencies are kept pinned, using a lockfile and `npm ci`.

**Harness hash.** The fingerprint that the eval scaffold's harness-integrity gate computes. Its inputs are the runner itself, any lockfile beside the runner or in the directory the runner is started from, and the files named in `_state.json.harness_paths`. Not included are `node_modules/`, the versions of the interpreter and the SDK, and every file absent from `harness_paths`.

**`--approve-harness`.** The runner flag that records the harness hash against which later runs are compared. Running it is the user's action. An unattended round must never pass it.